Late in a release cycle, an Android developer named Tomás finds a crash and wants his patch considered for the upcoming version. His team tracks such asks as fix requests in Runway, and he would like an AI agent to handle the filing and the follow-up.

Four tools in the Runway (runway.team) connector for Claude deal with fix requests: `create_fix_request`, `approve_fix_request`, `get_fix_request` and `get_fix_request_form_fields_settings`. Going by the names, they cover creating a request, approving one, retrieving one, and retrieving the settings for the request form's fields.

These tools are within an agent's reach because the connector provides AI agents with access to the user's Runway instance. With the connector added to Claude from the claude.com marketplace, Tomás can ask an agent to create the request and later to retrieve it.